An associate has five graphs bunched at the back of a results write-up, none labeled, and most show annual history. He asks what a finished set of visuals looks like. The earnings-analysis skill's format checklist, in the best-practices guide of the earnings-reviewer plugin in Anthropic's anthropics/financial-services repository, calls for 8-12 charts embedded throughout an earnings update.

Each chart has a caption above and a line below in these forms:

```
Figure X - [Title]
Source: [Source]
```

Charts should focus on quarterly trends, highlight changes such as beats, misses and revisions, and use professional styling. The guide says that quarterly progression charts are the most valuable. He needs at least three more charts, a shift toward quarterly data, both labels on each one, and placement across the document instead of at the end.